`Anthropic\Client` is the standard client class of the Anthropic PHP SDK for the Claude API. It can be constructed with no arguments. In that form it reads `ANTHROPIC_API_KEY` from the environment, or it uses another configured credential, such as a profile set up with `ant auth login`.

```php
use Anthropic\Client;

$client = new Client();
```